Traces and logs can stop reaching both your OpenTelemetry collector and Anthropic while the metrics and usage events that Claude for M365 sends to Anthropic continue as before. In that state the add-in for Excel, PowerPoint, Word, or Outlook also withholds your configured headers, and the data Anthropic still receives records the refusal without the address itself. This is how the add-in behaves after loading a refused `otlp_endpoint` address, and it lasts until a correction takes effect.